"Respond in this format:" is the phrase that adds format specification to Anthropic's retrieval-grounded IT support prompt for Claude. It comes after the knowledge base and introduces this template:

```text
<response>
  <kb_entry>Knowledge base entry used</kb_entry>
  <answer>Your response</answer>
</response>
```

The `<kb_entry>` tag holds the entry Claude used, and `<answer>` holds the reply to the user. With the knowledge base and the template in the same prompt, both the material behind the answers and their shape stay consistent.